`target_type` filters the shares of a member-owned plugin at `GET /v1/organizations/plugins/{plugin_id}/shares` in the Claude Enterprise Plugins API. A share's target is one of three kinds: `organization` for every member, `rbac_group` for a group, or `organization_member` for a single named member identified by `user_id`. A listed share grants access only while that kind of sharing is turned on for the organization in claude.ai, so the list can contain shares that currently give no access.